An operations director reads a defect report late on a Friday. The order shows as partly fulfilled, yet no one has verified what the customer received. She asks whether the report can simply say nothing got out.

It cannot, because the nonconformance report (NCR) contract in the claude-for-manufacturing plugin holds that unchecked is not "no escape", an escape being parts at or past a customer. When customer locations are unverified and parts were plausibly shipped, the record looks like this:

```yaml
escape_occurred: false
escape_possible: true
escape_detected_at: null
```

`escape_occurred` stays false because nothing places parts at a customer yet. The NCR also carries the named shipment check in `verify_shipment_action` and a conditional notification draft, which says it goes only if that check finds parts shipped. The contract's reason: "Silence on a plausible escape is how a contractual clock runs out unnoticed."